When a Model Context Protocol (MCP) operation fails under specification 2026-07-28, the reply reports an integer `code` and a `message` inside an `error` object, optionally with extra detail of any type in `data` (nested errors, for example). The reply echoes the request's ID; the one exception is a request so malformed that its ID could not be read, and the shape marks `id` as optional. This message type is the error response:

```typescript
{ jsonrpc: "2.0"; id?: string | number; error: { code: number; message: string; data?: unknown } }
```